**The Plan usage limits section in Claude**

Plan usage limits is the section at the top of Claude's Settings > Usage page for Pro, Max, Ultra, Team and seat-based Enterprise plans. It has two parts. **Current session** shows how much of the plan's five-hour session limit has been used so far, plus the time remaining in the session. **Weekly limits** shows when the plan's weekly usage limit resets, for all models, and for Fable if the plan includes it. Verified Ultra accounts won't see a five-hour session limit.